Ashwin Sreenivas, CTO and co-founder of Decagon, described the gap his company set out to fill in Anthropic's Decagon case study. "Most automated solutions either point you to a generic help article or give you a list of steps to follow," he said. In his view, even recent AI-powered tools feel impersonal and put the burden on the customer. Sreenivas said Decagon saw an opportunity to build something that acts like a skilled support agent, one that understands the customer's specific situation and takes care of everything.